Two general counsels compare notes over lunch. One reads every speech that an agency's commissioners give, the other skips them all, and each wonders whether the other has it wrong.

According to the cold-start-interview skill of the regulatory-legal plugin, in Anthropic's claude-for-legal GitHub repository, both can be right, because companies calibrate materiality very differently. In its words, "a company under a consent decree cares about speeches; a company the agency has never heard of can ignore them." When either of them runs `/regulatory-legal:cold-start-interview`, a speech by a commissioner signaling priorities is one of the example types that Claude puts to them, asking whether they want it immediately, in a weekly digest, or not at all. Their answers build each company's own materiality threshold, the filter that decides what surfaces and when.